A Claude Code Action automation step starts with `- uses: anthropics/claude-code-action@v1` and has a `with:` block holding two inputs. The `prompt:` input carries the task instructions, frequently written as a multi-line `|` block, and `anthropic_api_key:` reads the key from `${{ secrets.ANTHROPIC_API_KEY }}`. Supplying `prompt` makes the action run automatically in agent mode instead of waiting for an @claude mention.

```yaml
steps:
  - uses: anthropics/claude-code-action@v1
    with:
      prompt: |
        Update the API documentation in README.md to reflect
        the changes made to the API endpoints in this PR.
      anthropic_api_key: ${{ secrets.ANTHROPIC_API_KEY }}
```